Receiving Zoom events through webhooks involves three jobs: CRC validation, verifying signatures, and handling the events themselves. A developer who wants to see these in working code can read an example server built on Express.js. It is kept in `examples/webhook-server.md`, one of the example files of the `build-zoom-rest-api-app` skill, which serves as the Zoom REST API reference in the partner-built Zoom plugin for Claude in Anthropic's knowledge-work-plugins GitHub repository.